**Q: I've pencilled in ten weeks for our AI pilot and told my team not to expect efficiency gains in the first fortnight. Is that realistic?**

That plan fits Anthropic's Enterprise AI Transformation Guide. It says most successful pilots run 8-12 weeks, which is long enough to see meaningful patterns and short enough to maintain momentum. Expect the first 2-3 weeks to go to onboarding and adjustment as users learn the tool. Measurable efficiency gains typically emerge by week 4-6. Quality improvements and adoption patterns become clear by week 8-10, so a ten-week pilot reaches the end of that window.